Metadata extraction and search were two of the use cases in which Box was using Claude to power enterprise AI agents. They were named as examples rather than as a complete list of Box's use cases. How Box applied Anthropic's Claude to this work was one of the topics of a joint Anthropic and Box webinar, available on demand on claude.com, called "AI agents in the Enterprise."